When a workflow is written around a kind of tool, such as email marketing, design or SEO, it does not depend on one vendor's product. Plugins are written this way according to `marketing/CONNECTORS.md` in the GitHub repository anthropics/knowledge-work-plugins, which says that they "describe workflows in terms of categories" instead of naming particular products. Anthropic's word in that file for this property is "tool-agnostic".